An IT generalist at an architecture firm, Lena, wants her server to receive live media from the firm's ordinary Zoom meetings. She is unsure which kind of app to create and which notification to wait for. According to the zoom-rtms skill in the partner-built Zoom plugin (anthropics/knowledge-work-plugins), building Zoom Realtime Media Streams (RTMS) for Zoom Meetings is the standard setup. It uses a General App with OAuth, and the webhook event is `meeting.rtms_started`.

The event matters because RTMS processing is event-triggered: the backend waits for an RTMS start webhook event before stream handling begins. Following the skill's setup steps, Lena goes to marketplace.zoom.us, picks Develop and Build App, chooses General App and User-Managed, enables Event Subscription and selects `meeting.rtms_started` and `meeting.rtms_stopped`. The skill suggests starting from its SDK Quickstart or Manual WebSocket guide.